**Q: A colleague sees prices in Claude Code's `/model` picker, but I'm on Amazon Bedrock and see none. Is my install broken?**

Nothing is broken. Prices appear when Claude Code talks to the Anthropic API, either directly or through an LLM gateway that proxies it, and each row shows the price of the model that row selects. On third-party providers such as Amazon Bedrock, and on the Claude apps gateway, the provider or gateway decides what you pay, so the rows carry no price.

The figure is only a display label. It has no effect on which model a row selects or on what your provider bills.